# Four Plugin Settings Templates Compared

The file `example-settings.md`, part of the plugin-settings skill in the plugin-dev toolkit (GitHub repository anthropics/claude-plugins-official), offers four templates for Claude Code plugin settings files. Each template places its settings in frontmatter, the YAML block at the top of the file, with markdown text beneath.

| Template | File | Frontmatter keys |
|---|---|---|
| Basic configuration | `.claude/my-plugin.local.md` | `enabled`, `mode` |
| Advanced configuration | `.claude/my-plugin.local.md` | `enabled`, `strict_mode`, `max_file_size`, `allowed_extensions`, `enable_logging`, `notification_level`, `retry_attempts`, `timeout_seconds`, `custom_path` |
| Agent state file | `.claude/multi-agent-swarm.local.md` | `agent_name`, `task_number`, `pr_number`, `coordinator_session`, `enabled`, `dependencies`, `additional_instructions` |
| Feature flag pattern | `.claude/experimental-features.local.md` | `enabled`, `features`, `experimental_mode` |

The basic and advanced templates differ in range. The basic one sets just `enabled: true` and `mode: standard` and follows them with a short description. The advanced one demonstrates several value types: booleans such as `strict_mode: false`, numbers such as `retry_attempts: 3`, a quoted string in `custom_path: "/path/to/data"`, and an inline list in `allowed_extensions: [".js", ".ts", ".tsx"]`.

An agent's state, rather than plugin options, fills the frontmatter of the agent state template. Its body carries the task assignment, divided into Requirements, Success Criteria and Coordination sections.

In the feature flag template, the enabled features form a YAML list under `features:`, with the sample entries `ai_suggestions`, `auto_formatting` and `advanced_refactoring`. Its boolean `experimental_mode` is set to false, which means stable features only.